The Claude Financial Data Analyst, a Next.js quickstart in Anthropic's claude-quickstarts repository, relies on two Claude models for its data analysis: Claude Haiku 4.5 and Claude Sonnet 5.5. Its README lists this under the feature heading "Intelligent Data Analysis". The app uses these models so that users can examine financial data in a chat and have charts generated from it.